Using a local-path remote or a `git://` remote from a lifecycle hook on a Claude Code self-hosted runner has required an extra setting since release 2.1.280. That setting is `GIT_ALLOW_PROTOCOL`. It came as part of a change under which git in the runner's lifecycle hooks disregards any hook folders and programs that the runner's shared git files name.